# Study glossary: OpenTelemetry names in the Anthropic Go SDK's `option` package

Five identifiers that start with `option.` shape how the Anthropic Go SDK works with OpenTelemetry tracing. This snippet uses all of them:

```go
client := anthropic.NewClient(
    option.WithTracerProvider(provider),
    option.WithOpenTelemetryTracesContentMode(option.OpenTelemetryContentModeContent),
)
quietClient := anthropic.NewClient(option.WithoutOpenTelemetry())

message, err := client.Messages.New(ctx, params, option.WithOpenTelemetryConversationID("conv_42"))
```

**Client option.** An argument to `anthropic.NewClient` that configures the client being built. Several OpenTelemetry client options can share one constructor call, as `client` shows by receiving a tracer provider and a traces content mode together.

**Request option.** An argument placed after the params in a call such as `client.Messages.New`, applying to that call.

**`option.WithTracerProvider`.** A client option that hands an OpenTelemetry tracer provider, the object that produces spans, to the client under construction.

**`option.WithOpenTelemetryTracesContentMode`.** A client option that sets the content mode for traces. It expects a content mode value as its argument.

**`option.OpenTelemetryContentModeContent`.** A content mode value rather than an option. It is the one name in this list without a `With` prefix, and it appears inside the parentheses of `option.WithOpenTelemetryTracesContentMode`.

**`option.WithoutOpenTelemetry`.** Passed at construction, it yields a client that does not use OpenTelemetry. In the snippet, `quietClient` is such a client, and it exists alongside the traced `client`.

**`option.WithOpenTelemetryConversationID`.** Used as a request option, it attaches a conversation ID to a single call. The last line of the snippet gives that one `Messages.New` call the ID `conv_42`.